`customer-inquiry-intake`, the RFQ (request for quotation) intake skill of the Claude for Manufacturing plugin, sends nothing to the customer. It drafts the open questions as sendable text, and the estimator is the one who sends them. The skill names that send as Chain 1's first approval gate. Microsoft 365 is read-only by default, no mail is sent on anyone's behalf, and nothing is written back to the ERP.